Checking whether one particular Slack channel is set up for Claude Tag does not require paging through the whole workspace. A lookup by Slack identifiers returns the channel as the only element of `data`, and an empty `data` array means that the channel is not set up. The pagination parameters `limit` and `page` have no effect on such a request. The lookup is made on the Claude API's beta endpoint `GET /v1/organizations/claude_tag/slack_channels` by adding `slack_channel_id` to `slack_workspace_id`.